# Retries of scheduled runs after provider failures

Retries of a scheduled run in Claude Desktop on third-party (3P) happen when the inference provider or gateway gives no answer, or returns a server error such as 500, 503, or 529, before Claude starts to respond. The app starts the run again up to eight times over three to four hours and stops at the task's next scheduled time. The user is notified of the first failure and of the final outcome. A 401 or 403 response isn't retried, nor is a failure after Claude has begun responding. With no network connection on the device, the run waits.